Which `model` values can return multiple tool calls in one turn on the Claude API? The IDs with a 4 version number are `claude-haiku-4-5-20251001`, `claude-opus-4-5-20251101`, `claude-opus-4-6`, `claude-opus-4-7`, `claude-opus-4-8` and `claude-sonnet-4-6`. Those with a 5 version number are `claude-haiku-5-5`, `claude-sonnet-5`, `claude-sonnet-5-5`, `claude-sonnet-5-6`, `claude-opus-5`, `claude-opus-5-5`, `claude-opus-5-6`, `claude-mythos-5`, `claude-mythos-5-1`, `claude-mythos-5-2`, `claude-fable-5`, `claude-fable-5-1` and `claude-fable-5-2`. One more, `claude-mythos-preview`, completes the set. All of them support the feature known as parallel tool use.